Should people log in to the app with a password, an emailed link, or a company account? Camille is building a desktop assistant that acts as a Model Context Protocol (MCP) client, and she plans to ask the protocol's authorization experts which login screen MCP requires.

The MCP Authorization Interest Group lists authentication of end users to MCP clients as out of scope. How a host application authenticates its own users is a host concern, not a protocol concern, so Camille's team makes that choice within their own product. Other questions from the same project do fit the group's `#auth-ig` Discord channel. Examples are how her client registers through Dynamic Client Registration or Client ID Metadata Documents, and how it requests scopes and presents them to users.